**Keeping a copy of an unsaved Claude Code conversation**

Suppose you try to branch or fork a conversation in Claude Code and learn that it is not being stored. The way to hold on to its contents is `/export`, which gives you a copy of the conversation. The cue to use it is a message containing `isn't being saved`, printed by commands like `/fork` and `/branch`.